**One path variable for scripts, markdown and JSON**

A Claude Code plugin refers to its own files from running scripts, from component files and from manifest JSON. A bash script can load shared code with `source "${CLAUDE_PLUGIN_ROOT}/lib/common.sh"`, since the value is present in its environment. A command, agent or skill file can contain a line such as this:

```markdown
Reference scripts at: ${CLAUDE_PLUGIN_ROOT}/scripts/helper.py
```

A hook or MCP server field can read `"command": "${CLAUDE_PLUGIN_ROOT}/scripts/tool.sh"`. The plugin-structure skill in Anthropic's plugin-dev plugin shows all three contexts using the same variable, `${CLAUDE_PLUGIN_ROOT}`.